**Python worker plus a C# backend, both calling Claude. Tracing installs for each?**

*Neither has OpenTelemetry today.*

Each service needs the latest Anthropic SDK and, because neither uses the OpenTelemetry SDK yet, one OpenTelemetry package that brings a console exporter for printing spans (the records of traced requests and tool uses). For the Python worker, pip handles both:

```bash
pip install --upgrade anthropic
pip install opentelemetry-sdk
```

The C# backend gets its two packages through `dotnet add package`:

```bash
dotnet add package Anthropic
dotnet add package OpenTelemetry.Exporter.Console
```

The second command in each pair is only for applications that are new to OpenTelemetry. A Python or C# service that already uses the OpenTelemetry SDK skips it.